To send less replayed reasoning in a Claude API conversation without invalidating the remainder, a client can trim thinking blocks at the edges. Dropping the oldest ones first works, dropping the latest ones works, and so does dropping every one. What survives has to be a contiguous stretch of the sequence as originally produced. The trimmed reasoning is lost, but the remaining blocks still pass the preserved-thinking check, which verifies thinking blocks sent back in the history.